**Worked Example: A First COBOL Component, Start to Finish**

Consider a hypothetical team that follows the approach in Anthropic's article on COBOL modernization with AI, which Anthropic says works for COBOL systems of any size.

**Selecting the target.** The team picks one workflow with clear boundaries and moderate complexity, as Anthropic recommends for a first project.

**Analyzing and documenting.** AI examines the workflow and finds that it is coupled to another module through a file that both use. This is an implicit dependency, the kind of link that static analysis does not show because the data passes through files, databases or global state. Shared data structures and initialization sequences that affect runtime behavior fall in the same class. Anthropic says such links are what makes COBOL modernization risky, and here the team learns of one before the migration begins.

**Planning and defining tests.** No code changes yet. AI drafts preliminary function tests to check that the migrated code's outputs are identical to the legacy COBOL's. The engineers decide whether the tests are enough, which business scenarios subject-matter experts should validate by hand, and which performance benchmarks apply.

**Implementing.** Work proceeds a component at a time. AI translates the COBOL logic into a modern language, creates an API wrapper around the legacy module that is staying in place, and builds scaffolding to run old and new code side by side. When one step fails validation, the team corrects it while the scope is small and has no weeks of work to roll back.

**Reviewing the result.** Anthropic says a carefully validated first component builds organizational confidence and surfaces the adjustments needed for the organization's systems.